**Deferred tools before and after their first reference**

A deferred tool, one declared to the Claude API with `defer_loading: true`, has two phases. Until a message or a tool search result refers to it, the tool is outside Claude's context and outside the prefix check, the comparison that decides whether thinking is still valid on models with preserved thinking. During that phase it can be added, updated, or removed without counting as a change. From the first reference onward, each of those actions is a change. Switching `defer_loading` on or off counts as changing `tools` as well.